Defense.com Threat Analysis, a plugin for Claude, covers the team as well as the threats. Once Claude is connected to a Defense.com portal through the plugin, users can view team workload and assignments drawn from that portal. Two entries in the plugin's tool list are named for these subjects: `get_workload_analysis` for workload, and `get_threats_by_assignee` for threats by the person they are assigned to.